**Writing a filter for list items, not the wrapper**

When reshaping a Claude API list in the `ant` CLI, the expression is written as if it faced a single item. There is no need to step through the pagination envelope, since the CLI evaluates the expression once per item. Keeping just two fields of each beta agent looks like this:

```bash
ant beta:agents list --transform "{id,name}" --format jsonl
```

Only `--format raw` changes the target, making it the envelope. The expression is a GJSON path, and the flag that accepts it is `--transform`.